OAuth tokens handed out by MCP servers behind a possibly compromised tunnel need rotation of their own, and that work happens alongside re-provisioning a fresh tunnel. Ahead of it, with the old tunnel already archived, Anthropic support should receive a report of the incident. Service then waits on one more check, a review of proxy, cloudflared and MCP server logs spanning the period when the compromise may have occurred. These actions close out the suspected-breach procedure for Claude Platform MCP tunnels, a research preview feature.